**Configuration warnings in `/status`, `claude doctor` and the Claude apps gateway**

`/status` and `claude doctor` gained a notice in Claude Code 2.1.328 (November 19, 2026) for an OpenTelemetry exporter that has no endpoint and whose data would likely be lost. The Claude apps gateway got a warning of its own in that release, shown at startup when a policy's `maxEffortLevel` is not a valid effort level.